**Being asked which matter a DPA review is for**

In-house users of Anthropic's privacy-legal plugin see no matter prompts by default, because `Enabled` under `## Matter workspaces` in the practice-level CLAUDE.md defaults to `✗` for them and practice-level context is used. The question of which matter the work belongs to arises only when workspaces are turned on and none is active. The user can then say `practice-level` or pick a matter with this command:

```
/privacy-legal:matter-workspace switch <slug>
```

This check is part of the plugin's `dpa-review` skill for Data Processing Agreements.